**Offering Amazon Bedrock Mantle models in the Claude Code picker**

To show a Mantle model as a custom choice in `/model`, an admin puts its ID, beginning with `anthropic.`, in the `availableModels` list. Entries in the Mantle format go to the Amazon Bedrock Mantle endpoint when that endpoint is enabled. Adding one has a side effect: because the ID contains a family name, the wildcard entry for that family stops applying. The picker remains limited to what is listed, so other models of the family stay available only if their version prefixes or full IDs are listed too.